**Predicting each tool's policy after you send a toolset**

Take three tools in a request that switches their toolset to `{"type": "always_ask"}`. The first tool's settings arrive without a permission policy, so they are stored with `always_ask`. The second tool's were read earlier showing `auto` and are returned unchanged, so `auto` stays. The third tool's are missing from the request, so they are discarded, and that tool now follows the toolset in everything, its enabled state included. These per-tool settings are the `configs` entries (`Configs` in C# and Go), and the three rules hold for the Claude Managed Agents beta on Amazon Bedrock.